Claude Academy's tutorial on data handling and AI use policy for nonprofits, which covers Claude Team and Enterprise plans, builds a one-page policy from six decisions. The admin in charge of the organization's Claude settings works through them with the signer, the leader who approves the policy. The decisions are: (1) purpose, meaning why the organization uses AI; (2) what is encouraged, what needs a conversation first, and what is off-limits; (3) how Claude handles the organization's data; (4) a person checks the output; (5) which tools; and (6) the policy owner, Primary Owner, signer and review date. Each decision becomes a short part of the finished page.